A developer building a podcast show-notes generator left out retry logic, trusting the Claude SDK to repeat anything that went wrong. Later an episode turns up with no notes, and the log shows a single attempt ending in `schema_enforcement_failed`.

The generator uses structured outputs, which constrain Claude's reply to a JSON schema. Models later than Claude 5.5 can return this stop reason when the reply doesn't match. The SDK makes no automatic retry for it. On the Claude API the response normally arrives with a 200 status code and isn't an error.

Retrying is the application's job. The code should check `stop_reason`, discard the failed response and send the request again, since it is valid and can succeed. After a repeat failure, the developer should compare prompt and schema, and if they agree, log the episode or pass it to a person.